After sending Claude a request for March figures, an office manager notices she meant April. She edits her message, yet the work continues on March. She then considers posting the fix as a fresh message in the channel.

Neither move suits Claude Tag. Editing a message that was already sent has no effect, and each top-level message starts a new task. The correction should go in a new reply inside the existing thread, saying to use April instead.

The same rule guides how she organizes work: an unrelated job, such as ordering supplies, gets its own thread. One thing does cross thread boundaries. Claude's channel notes, which hold what has been saved to memory for the channel, apply to every thread in that channel.